**I've built plenty of REST clients, so I was going to send a PATCH to change a service account's membership in a workspace through the Claude API. That's the update method, isn't it?**

It isn't. The Claude API's Update Service Account Workspace Member endpoint is defined with POST, sent to the path of the individual service account:

```
POST /v1/organizations/workspaces/{workspace_id}/service_accounts/{service_account_id}
```

Create also uses POST, so the path is what separates them: Update ends in `/{service_account_id}`, and Create stops at `/service_accounts`. The update call requires an OAuth access token with the `org:admin` scope, available from `ant auth login --scope org:admin` or a workload identity federation rule. Admin API keys are not accepted here.